**Q: Force sandbox mode in Claude Code for every developer in the org. Possible?**

Yes. Set `sandbox.enabled` to `true` in managed settings, the highest-priority configuration tier in Claude Code, which user and project settings cannot override.

On Claude Enterprise, an Owner or Primary Owner can define it as a server-managed setting in Organization settings, Claude Code, Managed settings, with no device management (MDM) tool required. Clients signed in to the organization fetch it at startup and poll hourly for updates. Claude Console has no native UI for this, so Console teams push settings to machines through MDM (Jamf, Intune) or config management (Ansible, Puppet).

If server-managed settings deliver any keys, settings deployed to the device are ignored entirely. Run `/status` to see which managed source is active.